**Q: My custom tool finished running. What do I send back to the Claude Managed Agents session, and how does it know which call the output is for?**

Send a `user.custom_tool_result` event. Its `custom_tool_use_id` field ties the output to a call: set it to the `id` of the `agent.custom_tool_use` event in which the agent requested the tool. In Python (Managed Agents is in beta):

```python
client.beta.sessions.events.send(
    session_id,
    events=[
        {
            "type": "user.custom_tool_result",
            "custom_tool_use_id": call_id,
            "content": [{"type": "text", "text": text}],
            "is_error": is_error,
        },
    ],
)
```

Here `call_id` is that event's `id`, `text` is the tool's output, such as "Deployed to staging.", and `is_error` is `False` for a success or `True` for a failure.